**When answers miss the background material**

Luis runs a small architecture practice, and his AI assistant gives generic replies because it has never seen the firm's project briefs. His stopgap is to paste pages of text at the start of each conversation.

The Model Context Protocol (MCP) has a server primitive, or building block, for this kind of material: Resources. The MCP specification version 2026-07-28 defines Resources as structured data or content that provides additional context to the model, and an MCP server is what provides them.

The briefs are information for the model to draw on. They are neither instruction templates, which MCP calls Prompts, nor executable functions, which MCP calls Tools. Luis asks his contractor to build an MCP server that offers the briefs as Resources, which the client application then attaches and manages as context.